**Q: Once I call `endChat`, is my Zoom Contact Center teardown finished?**

The `build-zoom-contact-center-app` skill lists more than that. The final step of its common lifecycle is to end the flow and release resources, and it names three items for that step:

- `endChat` or `endVideo`
- `logout`/`logoff`
- uninitialize/release

Calling `endChat` accounts for only the first item. Logging out or off and uninitializing or releasing appear in the same step. The skill belongs to the partner-built Zoom plugin in the anthropics/knowledge-work-plugins GitHub repository, and this cleanup is step seven of seven, after the integration has handled engagement state changes and context switching.